**Worked Example: Scoring a Database Migration Change**

A developer has edited a database migration file in a repo where PagerDuty's Pre-Commit Risk Score plugin has never been run. The change is not yet committed, and the developer wants to know whether edits like it have been followed by incidents.

The developer runs:

```
/risk-score
```

Because the repo is new to the plugin, a PagerDuty service has to be associated with it. The plugin handles this by matching the repo name to a service automatically, or by offering a list from which the developer picks. The mapping is then cached.

Next comes the diff, the collection of changes awaiting commit. Database migration files are one of two kinds of change that the plugin's listing names for this use, and authentication code is the other. The plugin identifies structural risk signals in the diff and cross-references them with past incident patterns. From that comparison, the developer learns whether similar changes have preceded incidents in the last 90 days.

The output arrives as a structured risk assessment containing:

- a 0-5 score
- incident context
- structural risk signals
- actionable recommendations

Later, the same developer modifies authentication code in that repo and runs `/risk-score` a second time. The repo-to-service mapping is already cached, and according to the listing, that caching makes subsequent checks instant. The plugin again looks for structural risk signals, compares them with the incident patterns of the last 90 days, and returns an assessment with the same four components.